# Choosing workspace coverage for an Anthropic telemetry destination

An `anthropic_telemetry_destination`, managed with the Anthropic Terraform provider, is an OpenTelemetry endpoint that receives spans from the workspaces it covers. Its `workspaces` attribute offers three optional nested blocks: `all`, `include` and `exclude`.

**Should every workspace export?** Use `all`, which covers every current and future workspace.

**Should only named workspaces export?** Use `include` with `workspace_ids`.

**Should a few be skipped?** Use `exclude` with `workspace_ids`.

```terraform
resource "anthropic_telemetry_destination" "example_telemetry_destination" {
  endpoint_url = "https://gateway.example.com"
  workspaces   = { exclude = { workspace_ids = ["wrkspc_..."] } }
}
```

In both list blocks, `workspace_ids` is a set of at most 100 IDs in the form `wrkspc_...`, and their order does not count. An empty list has opposite effects: `include` without IDs covers no workspace, while `exclude` without IDs covers all of them.

**Is a listed workspace archived?** You can't add an archived workspace to either list. One that is already listed can stay there, but a replacement of the destination fails until you take it out of the configuration.

**Can `updated_at` show when the list changed?** Only in part. This read-only timestamp marks the last change to the destination's configuration or state. An update that changes the list moves it, while adding or removing a single workspace on the list does not. It also ignores changes to `delivery_health`, the attribute holding recent delivery results, and it always moves when an update sets a header value, even an identical one.